**Comparing the two kinds of tool names in the Campfire integration for Claude**

The Campfire listing in the Claude marketplace names 12 tools, which are the named operations that the integration makes available to Claude. The integration connects Claude to a user's Campfire ERP (enterprise resource planning system) so that the user can search, analyze, and retrieve its data directly in Claude. By name, the tools fall into a group of nine and a group of three.

**Nine names that begin with `get_`**

- `get_accounts`
- `get_aging`
- `get_budgets`
- `get_contracts`
- `get_departments`
- `get_entities`
- `get_tags`
- `get_transactions`
- `get_vendors`

**Three names taken from financial statements**

- `balance_sheet`
- `cash_flow_statement`
- `income_statement`

The groups differ in how their names are built. Each name in the larger group joins the prefix `get_` to a noun: accounts, aging, budgets, contracts, departments, entities, tags, transactions, or vendors. Names in the smaller group have no prefix, and each is simply the title of a financial statement written in lowercase with underscores. The balance sheet tool, for example, is `balance_sheet`.

Order on the listing follows the same split. The nine `get_` tools come first, running alphabetically from `get_accounts` to `get_vendors`, and the three statement tools close the list, also alphabetically, ending with `income_statement`.

All 12 appear on the page at claude.com/marketplace/plugins/campfire, under the tagline "Search, analyze, and export Campfire data."